A consultant hopes to open an email to a busy executive by mentioning something that person has said in public, but she has no time to hunt through interviews and articles. Yash Tekriwal, Head of Education at the sales outreach platform Clay, described a two-step way to do this in Anthropic's case study. First, Claygent, Clay's AI research agent, works with Claude to scrape the public web for the prospect's thought leadership, such as podcast appearances, blog posts and media mentions. Second, it uses a tailored prompt containing instructions on tone and examples of good copy to generate a highly personalized email that references what it found.